With many prompting tips to try, which one comes first? For Claude Fable 5.2 and Claude Mythos 5.2, Claude Platform answers by stating the order in which its advice is to be applied, and it supplies actual prompt text alongside the advice. A developer finds both at `https://platform.claude.com/docs/en/build-with-claude/prompt-engineering/prompting-claude-fable-5-2.md`, the guide called Prompting Claude Fable 5.2.